**Finishing and spreading a proof-of-possession specification for MCP**

Improving security by adopting existing standards is a stated aim for the Model Context Protocol (MCP), and one concrete step toward it is completing a proof-of-possession specification and pushing for broad uptake. The roadmap dated 2026-11-16 gives that work to a group still being formed in the current period, the Agent Identity Working Group. The specification in question is Demonstrating Proof of Possession, abbreviated DPoP. Developers should read this as the maintainers' intention, since roadmap items carry no guarantee of delivery.